Lena, a contractor, started work in a client's codebase where someone had tried to save everyone a step by listing login-related environment variables in the Claude Code configuration. It didn't work for her, and Claude Code showed a message containing `set your own sign-in in your shell or ~/.claude/settings.json`.

The message relates to `env`, the place in Claude Code's settings for environment variables. There are variables that Claude Code ignores in `env`, and this text appears in connection with them. It also names the way forward: Lena sets up her own sign-in in one of two places. One is her shell, and the other is the settings file in her home directory, `~/.claude/settings.json`. Either location is what Claude Code points her to, so she picks one and puts her sign-in there.